# Questions about the directory developer portal

**What is the portal for?**
It manages listings in Anthropic's directory, the catalog of plugins and connectors that people browse inside Claude. The address is claude.ai/directory/manage, and it spans a listing's whole life. There you submit, follow the status of each submission, publish new versions, see usage, and change or delist the listing.

**Do I need one listing per Claude app?**
No. A single submission produces a single listing, which appears in every app that supports what your plugin contains.

**I submitted before the portal existed. Does my listing change?**
It stays as it is.

**Then why would I move it?**
The portal adds things that the older listing lacks. You get a status for each submission and usage figures for a published plugin. You also get new versions: the directory scans them and, once they're published, delivers them to people who already have the plugin.

**Can my organization ask to be Verified from the portal?**
Yes. On the **Submissions** page, select **Help and appeals** and then **Request verified**. You need a paid plan and a proven domain, and a person at Anthropic decides the outcome.

**Is that the same as the Verified label on a connector?**
No. Verified status for an organization is separate from the label on an MCP connector listing.

**Who can use the portal to submit?**
Accounts on Pro, Max, Ultra, Team or Enterprise. Free accounts can't submit. On Team and Enterprise an Owner can, and an Enterprise Owner can grant the **Directory** permission to other members through a custom role.